The `video-sdk/linux` skill in the partner-built Zoom plugin for Claude compares the Zoom Video SDK across platforms. It rates headless support, meaning operation without a display, as excellent on Linux with Docker and as limited on Windows/Mac. The skill also records two Linux requirements: PulseAudio is required for audio, and virtual devices are required for headless use. On Windows/Mac, by contrast, audio is native and virtual devices are optional.